After rotating credentials, an engineer at a ferry operator wants proof that the new key can write. His idea is a harmless request: tell the timetable plugin to serve the version it already serves.

That request always has an effect in the Claude Enterprise Plugins API. `POST /v1/organizations/plugins/{plugin_id}` with the current `served_version_id` behaves in two ways:

- **Unpinned plugin:** it becomes pinned, which means later uploads are no longer served automatically. The pin cannot be removed through the API or in claude.ai.
- **Pinned plugin with no version waiting:** no field changes, no event is recorded, and the version's content scan is not checked. The pin is still set through the API, and no field reveals it. Saves in claude.ai then leave the served version alone until someone chooses a version there or a publish into the plugin goes through.

The call is therefore unsuitable as a key test.